**The capability offer at the end of the regulatory-legal cold-start interview**

The cold-start-interview skill of the regulatory-legal plugin, part of Anthropic's claude-for-legal repository, instructs Claude to ask "Want to see what I can help with?" once the config has been written. If the user says yes, Claude is to show a tailored, specific list of what the plugin does best, not a generic template. The skill's reasoning is that this single offer solves both the cold-start problem and the value-proposition problem. Claude is told to skip the step if the user already named a concrete first task during the interview.